`GET /v1/sessions` stands alone among Claude Managed Agents (beta) endpoints in supporting backward pagination at present. Its responses include `prev_page`, a cursor for the page before the current one. The auto-paginating iterators in the Anthropic SDKs never use that cursor, as they are forward-only, so the application reads `prev_page` and supplies it as `page`:

```
GET /v1/sessions?page=<prev_page from the current response>
```